Mem0's listing on the Claude marketplace names the situations in which its persistent memory is useful. It gives three specific examples: coding assistants that remember codebase conventions, support agents that recall customer history, and research workflows that build context over weeks. The listing then adds a general case, "any use case where Claude resets back to zero today".